Launcher detection in Claude Desktop SSH sessions on Amazon Bedrock relies on the host. Claude Desktop learns about a corporate launcher, which starts Claude Code on the host, from that host itself, as the account that signed in. It therefore can't make sure that a host reporting no launcher has none, or that a reported launcher is the organization's. Administrators should use their own controls on the host to keep Claude Code from running without their launcher.